# A prefix-by-prefix map of an EFS bucket

Listing an Amazon S3 bucket built by the Enterprise Frontier Safeguards (EFS) CloudFormation template shows several prefixes. The bucket is versioned, so an expired object first becomes a noncurrent version, an older copy that S3 removes later.

| Prefix | Contents | Expires after | Noncurrent for |
|---|---|---|---|
| `transcripts/` | Transcripts | `TranscriptsExpiryDays` | 3 days |
| `review-summaries/` | Review summaries | The shorter of the two expiry parameters | At most 3 days |
| `review-cases/`, `review-notices/`, `review-responses/` | Other review files | `ReviewExpiryDays` | `ReviewExpiryDays` again |
| `inventory/`, `safeguards-data/inventory/` | S3 Inventory reports | 14 days | 3 days |

`TranscriptsExpiryDays` allows 1 to 28 and defaults to 28; keep it unless Anthropic names another number. `ReviewExpiryDays` defaults to 2555, goes up to 9999, and counts from when a file is written or replaced. It covers any object whose name starts with `review-`. Set it at least 8 days above the case response time that Anthropic provides, because files expire even mid-review. A lower number also applies to existing files and can expire them. Deleting all versions removes a file at once. S3 rounds each step up to the next midnight UTC and deletes in the background, so removal can lag.

Grants and rules for retained data cover the top-level folders and also their counterparts under `safeguards-data/`. The daily inventory reports cover all object versions under `slab/` and `media/` in both places.

"Test setup" and later checks write, read and delete one small object under `verify/` or `safeguards-data/verify/`, and the transcripts check uses `transcripts/test-setup/`. Some of their role tries are meant to be refused.

The bucket defaults to `aws:kms` encryption with a bucket key and a rotating `SYMMETRIC_DEFAULT` key. It blocks all public access and carries the tag `anthropic-efs-template-version` = "2".